Not every integration with Claude Platform has to hold a secret key, because some authentication methods work without one. Consider those methods before creating anything. A key makes sense when a tool requires it or when your server has no identity provider available. At that point, match the kind of key to the job: managing the organization takes an Admin API key, while sending requests to Claude takes a Developer API key, which you create in the Claude Console.